A regional endpoint in Claude in Amazon Bedrock resolves to the one AWS region that you specify, which serves data-residency requirements. It costs 10 percent more than a global endpoint. The other type, the global endpoint, carries no pricing premium and routes requests dynamically across all available regions for maximum availability.